Stopping a trial early does not end safety monitoring. Adverse events are tracked until they resolve or stabilize, a final safety visit is encouraged, and enrolled participants stay in follow-up on either the protocol's schedule or an abbreviated one. Data gathered up to termination go through a final database lock, FDA and the institutional review board receive the final study report, and results appear on ClinicalTrials.gov per 42 CFR Part 11 if it applies. The clinical-trial-protocol skill in Anthropic's anthropics/life-sciences repository prescribes these steps in Section 10.2.